Wen manages support for a scheduling app. Bug reports from customers get stuck in the help desk instead of reaching developers, pressing messages sit unnoticed among routine ones, and she has no regular overview of what came in each day.

All three problems match tasks listed for Zapier for Customer Support, a Claude marketplace plugin that works through Zapier. It can escalate bugs to GitHub, GitLab or Shortcut, so a defect reported in a ticket can be passed to whichever of those tools Wen's engineers use. It can flag urgent tickets. It can also send a daily ticket digest, a once-a-day summary of tickets. The queues it works are in Zendesk, Freshdesk, Help Scout, Intercom and Front.